# Reading a log of failed compaction traffic

The entries below come from a service that uses on-demand compaction on the Claude API (beta `compact-2026-09-04`). A compaction request returns a `compaction` block holding a summary and a signature, and later requests send that block first in `messages`. Either kind of request can be rejected. Read the message first, since most 400s state what to remove or resend. Only some errors include an `error.details.error_code` with the `compaction_` prefix, and parameter errors never do.

**`400 compaction_block_misplaced`**
The swap was incomplete, and messages that were summarized still precede the block. Delete them so the block leads.

**`400 compaction_nothing_to_summarize`**
The request held no `user` or `assistant` content, as with an empty `messages` list. Include at least one such message.

**`400 compaction_content_mismatch`** or **`400 compaction_signature_invalid`**
Something edited the block's `content` or `signature` after the API issued it. Resend the original, untouched.

**`400 messages.0.content.0.compaction.citations: Extra inputs are not permitted`**
The block gained a field the API never returned, here `citations: null`. In Python, a plain `model_dump()` adds it, whereas `to_dict()` or `model_dump(exclude_none=True)` does not.

**400 stating that `compaction` is not one of the expected content block types**
This later request carried the block without the beta header, although the text says nothing about headers. The header belongs on every request containing the block.

**400 containing `requires anthropic-beta: compact-2026-09-04`**
The same omission happened on the compaction request itself, where the error names the missing header.

**`529 overloaded_error`, code `compaction_unavailable`**
The server had a temporary problem creating a block or reading one sent back. Retry the request.